A classroom aide hands out a worksheet that says to record answers in the table below, but no table appears, and the passage for question three has slipped onto the next sheet. Students flip back and forth and raise their hands.

The document integrity rules of the `k12-lesson-plan-creation` skill (Claude for Teachers, anthropics/k12-teacher-skills) rule out both problems. Every in-document reference must point at something that exists in the lesson package. The words "jot it in the table below" mean that the table is on the page. An exit ticket, the end-of-lesson check, prints as its own piece when it is collected separately. A reference table uses the same numbers as the problems it supports. In addition, a task's prompt, what it works from, its supports and its answer space all stay together on one page.